Back from three weeks of leave, Amara, a QA tester, updates Claude Code and wants to see what changed while she was away, especially anything about the sandbox. She also needs to sign in again.

Claude Code 2.1.345 changed `/release-notes` to `/changelog`. The command shows what's new since the last update and can be searched, so Amara types `/changelog` and searches for her topic. If habit makes her type `/release-notes`, the old name still works.

Signing in has its own change in that release. `claude login` and `claude logout` now point users to the following commands instead of starting a session:

```bash
claude auth login
claude auth logout
```

Amara runs `claude auth login` to get back in.